**The setting pin (QuickDesign narrative-arc reference)**

The setting pin is a phrase that the QuickDesign skill's narrative-arc reference, in the anthropics/claude-plugins-community repository, places at the end of each segment's prompt in a multi-segment video. It takes this form:

```
"in the same exact setting throughout — <scene tokens>"
```

The placeholder `<scene tokens>` is filled with specific words describing the scene. According to the reference, the pin handles location continuity, which means keeping the place consistent from one segment to the next.